Before the spring conference, a volunteer coordinator at a choral society writes down everything she does to documents: turn them into editable files and back again, combine programmes, cut long ones apart, shrink them, fix pages, lock some and stamp others as drafts. She asks whether a single plugin for Claude Desktop covers the whole list.

The Avanquest PDF API Extension, an MCP server that gives Claude Desktop access to PDF tools through the Avanquest PDF API, lists features that match it. They include converting PDFs to multiple formats and back, merging and splitting files, compression, page editing, password protection and watermarking. Its Claude marketplace listing adds one group that she had not thought of: advanced analysis of tags, forms, signatures and attachments.